"Setup finished, but do these two files belong together?" asks the sysadmin of a public library consortium, whose catalog server sits behind a Claude Enterprise MCP tunnel on Docker Compose. He supplied no certificate at deployment, so setup made the certificate authority (CA), and he has just deleted that CA and rerun setup to get a fresh one. One command, run in the deployment directory, answers his question:

```bash
sudo openssl verify -no-CApath -no-CAstore -CAfile data/ca.crt data/tls.crt
```

It tests whether the CA stored in `data/ca.crt` signed the proxy's server certificate in `data/tls.crt`. An `OK` lets him move on with the replacement. Should the output be anything else, he stops there and revokes nothing.